**`subscription_upgraded` (Claude Compliance API activity)**

`subscription_upgraded` appears in the list returned by the Compliance API endpoint `GET /v1/compliance/activities` when a subscription plan was upgraded, for example from Team to Enterprise. Two string fields on the `SubscriptionUpgraded` object describe the change. `old_plan` holds the previous plan type, and `new_plan` holds the plan type after the upgrade. Neither field is guaranteed: both are optional and can be null.